A one-off change of model for a single Claude Managed Agents session can be made at the session level. Normally the model, the system prompt and the tool list belong to the agent, configured through its `model`, `system` and `tools` fields. When just one session needs something else, it supplies replacements that reach no further than that session. The mechanism lives in the `agent` parameter used at session creation (`client.beta.sessions.create` in Python), and its name is `agent_with_overrides`.